A music-licensing marketplace has sandbox code that uses a short-term contractor's Claude API key. Someone suggests whitelisting the contractor's organization so the script keeps working, and the lead developer asks what that would expose.

In Claude Managed Agents (beta), adding an organization to the trusted organizations list makes its keys and access tokens work in the marketplace's sandboxes. Malicious code in a sandbox can then send the marketplace's data to that organization. Only organizations trusted with everything in the sandboxes should be added.

Calls made with a trusted organization's credentials also follow that organization's data retention, encryption and region settings. The agent's tool settings, approvals and budget don't apply to them. If the marketplace wouldn't hand the contractor everything in its sandboxes, it should move the call out of the `limited` sandbox instead.